On Claude Platform, the page named Pricing (https://platform.claude.com/docs/en/about-claude/pricing) carries the full price list for Claude models. Batch discounts belong to that list, and so do prompt caching rates. The caching rates are worth looking up model by model, since the price of a cache read is not the same share of the base input price everywhere. Claude Mythos 5, for example, charges $1 / MTok (per million tokens) for a cache read against $10 / MTok for input, while Claude Mythos 5.2 charges 2.5% of its base input price.